At an online language school, the claude.ai Owner has just finished her part of connecting Claude to the lesson-planning MCP server. She has several values copied and is about to paste all of them into the team chat for the engineer.

The handover for an MCP tunnel in Claude Enterprise treats these values in two ways. She gives the engineer the tunnel ID, which starts with `tnl_`, and the domain, which looks like `abc123.tunnel.anthropic.com`. The tokens go through the organization's secrets manager.

The tokens carry real power. A tunnel client that connects with the connect token can receive any request for the tunnel. The holder of a setup token can add or revoke a certificate authority on it. If the engineer uses their own certificates, no setup token exists, and only the connect token is sent.